"We're on Foundry" is all the ticket says, and the contractor adding long-conversation handling to a city's permit-application helper needs more detail. The plan is to summarize an applicant's older messages and resend the newest ones verbatim, using keep-tail compaction (Messages API, beta `compact-2026-09-04`). On Microsoft Foundry, the supported models depend on who hosts.

Microsoft Foundry (hosted on Anthropic) shares a 17-model list with Claude Models on Google Cloud (Google managed), covering everything the Claude API lists except Claude Mythos Preview. Microsoft Foundry (hosted on Azure) lists just seven: Claude Opus 5.5, Opus 5, Opus 4.8, Sonnet 5.6, Sonnet 5.5, Sonnet 5 and Haiku 5.5. A helper on Claude Opus 5.6 or a Fable model is therefore covered only when hosted on Anthropic, while those seven are listed under both hostings.